**Decision Guide: Matching a Content Need to What Gamma Offers**

Gamma is described on its Claude Marketplace listing as an AI content creation platform for visual communication at scale. The questions below pair common needs with the capabilities that the listing names.

**Does the team know what it wants to say but lack a finished design?**
Gamma starts from a description of what the user wants to communicate. Its proprietary AI storytelling engine creates the content from that description, and the listing characterizes the output as looking professionally designed, on brand and ready to share.

**Do many people produce material that has to look alike?**
The relevant features are brand kits, workspace templates and smart layouts. The listing credits these three with keeping every deck and doc consistent, and it extends that claim to an entire organization.

**Is the deliverable something other than a slide deck?**
Gamma goes beyond slides. These formats can be built in the same platform:

- Websites
- One-pagers
- Proposals
- Reports
- Social content

**Do several of these needs apply at once?**
A group that needs a proposal, a one-pager and a presentation can make all three in Gamma, since they are formats of one platform. The claims about professional appearance and brand consistency are the listing's own.